`AnthropicVertex` is the SDK client for Claude on Google Vertex AI, and it is not the client for Claude Models on Google Cloud (Anthropic managed). Vertex AI is operated by Google. Claude there now goes by the name "Claude Models on Google Cloud (Google managed)" and forms part of Google Cloud's Agent Platform. Its endpoints, request format and feature set are its own, so it should not be treated as interchangeable with the Anthropic-operated offering despite the nearly identical names.